**Who decides in the Claude Small Business plugin**

With the Small Business plugin, available on Pro, Max, Ultra, Team and Enterprise plans, Claude prepares the work and shows what it found. The calls that matter stay with the business owner and the professionals they work with. What to charge, what to sign and what to send the accountant are all decisions of that kind.